**Q: Our backend services call the Claude API. Can Claude Tag's Federated agent access let them authenticate to Anthropic using their own identity?**

It can't, because Federated agent access goes in the opposite direction. It is one-way: Claude Tag's agent identity proves who it is to your systems, such as a gateway you run, an AWS role, a Google Cloud identity, or your authorization server, by presenting a short-lived token that Anthropic signs. When your own workloads need to prove who they are to the Claude API, the feature to use is Workload Identity Federation on the Claude Developer Platform. Choose by asking who is proving an identity: Claude to you means Federated agent access, and your workload to the Claude API means Workload Identity Federation.